**`CLAUDE_CONFIG_DIR` and Claude Code credentials**

`CLAUDE_CONFIG_DIR` is an environment variable that changes where Claude Code looks for its stored credentials. Once it's set, the `.credentials.json` file lives under the directory it names. This includes the file that macOS falls back to when the Keychain rejects a write. The variable affects the macOS Keychain too, because Claude Code keys its Keychain entry to that directory. A session started with a different `CLAUDE_CONFIG_DIR` therefore reads a different entry.